Midway through a long conversation in a museum's history-guide app, the logs change shape. The app requests claude-fable-5, yet later turns show no usage for that model and no handover marker in the content. The developer suspects that his logger is dropping data.

Nothing is missing. The app runs server-side fallback on the Claude API (beta, header `server-side-fallback-2026-07-01`), and these turns were served by sticky routing. Once a fallback model has answered, later requests in that conversation that set `fallbacks` go straight to it, and the requested model doesn't run.

A turn served this way has no `fallback` blocks in `content`. Its `usage.iterations` contains a `fallback_message` entry and no entry for the requested model. The logger should therefore accept a turn without a claude-fable-5 entry and treat the `fallback_message` entry as the sign that a fallback model produced the reply.